Deepgram's research team replaced roughly 80% of its legacy stack with a new agent-native environment, according to Anthropic's case study on the speech-model company's adoption of Claude. The case study, which covers Deepgram's rebuild of its engineering on Claude, also reported that porting models to new hardware had become routine work.